Equipping a Claude Managed Agents (beta) agent with tools in Java means building one toolset object and attaching it to the agent request. Defaults for the set go in once through `.defaultConfig(...)`, and per-tool configs are added one call at a time with `.addConfig(...)`.

```java
import com.anthropic.models.beta.agents.BetaManagedAgentsAgentToolset20260401Params;

var toolset = BetaManagedAgentsAgentToolset20260401Params.builder()
    .addConfig(BetaManagedAgentsWebFetchToolConfigParams.builder().enabled(false).build())
    .addConfig(BetaManagedAgentsWebSearchToolConfigParams.builder().enabled(false).build())
    .build();
```

Pass the result to `AgentCreateParams.builder().addTool(...)`. The class doing this work is `BetaManagedAgentsAgentToolset20260401Params`, in the package `com.anthropic.models.beta.agents`.